Someone who wants Claude connected to their record of past team meetings can find a plugin for that purpose in the Claude marketplace on claude.com. That plugin is Spinach AI, and the history it links to Claude is the user's own Spinach AI meeting history. The phrase "the system of action for conversation data" is how the marketplace listing characterizes Spinach AI.